**`platform_workspace_external_storage_attached`**

`platform_workspace_external_storage_attached` is an activity type in the Claude Compliance API feed (`GET /v1/compliance/activities`), returned as the object `PlatformWorkspaceExternalStorageAttached`. It records that External Storage was attached to a workspace. Two string fields name the resources involved: `external_storage_id` is the tagged ID of the attached External Storage, and `workspace_id` identifies the workspace. Once the attach takes effect, the prompts and completions that Anthropic retains from that workspace go to the storage's bucket.